# Troubleshooting: odd numbers in a directory connector's Usage by product table

**Applies to:** authors of remote MCP servers published in the Claude connector directory, using the developer portal at claude.ai/directory/manage. The metrics are in beta, are computed daily, and can run up to 24 hours behind.

**What the table is.** Usage by product splits a server's calls according to the Claude product that made them, such as Cowork, Claude Code, Claude Desktop, and claude.ai. For each product it reports the call count over 7 days, the error rate, and p50/p95/p99 latency.

## Symptom: the rows don't sum to Tool calls (30d)

The **Tool calls (30d)** card counts the `tools/call` requests that Anthropic received for your server in the last 30 days. A sum of the per-product rows won't match it, and the mismatch is expected. There are four causes:

1. The table looks back 7 days, while the card looks back 30.
2. Low-volume rows are dropped. A product with fewer than 50 calls gets no row.
3. Only a fixed set of Claude surfaces can appear in the table.
4. The table excludes Anthropic's own internal monitoring traffic.

**What to do:** read the card for the overall total and the table for comparisons between products.

## Symptom: one product shows a high error rate

Suppose the Claude Desktop row has a high error rate while the rows for claude.ai, Claude Code, and Cowork are low. A high rate confined to a single product may come from a client-side issue on Anthropic's end and not from a fault in your MCP server.

**What to do:** compare the row with its neighbors before concluding that your code is broken. The pattern makes a client-side cause possible, but it doesn't prove one, so your server remains a candidate.